A market-research startup built its report generator on Claude Mythos Preview. Claude writes code that runs many searches and discards irrelevant hits. A customer now asks for the generator on Microsoft Foundry (hosted on Anthropic).

That search script is programmatic tool calling, in which Claude calls tools from code inside a code execution container. Claude Mythos Preview supports it on the Claude API only. The model is not listed for Microsoft Foundry (hosted on Anthropic), Claude Models on Google Cloud (Anthropic managed), or Claude Platform on AWS.

Keeping Claude Mythos Preview for this feature means staying on the Claude API's Messages API. To serve the Foundry customer, the startup switches to a model supported there, such as Claude Mythos 5.2, Mythos 5.1 or Mythos 5, and keeps the code execution tool at version `code_execution_20260120` or later.